A manufacturing firm is responding to a suspected intruder on the host behind its parts-lookup tunnel. The developer's runbook branches on whether the tunnel's page has the banner "This is a beta tunnel" or a **Beta token**. The Owner sees neither one, only something labelled **Tunnel token**.

That label appears when a Claude Enterprise organization doesn't have access to MCP tunnels. It takes the place of the banner or the **Beta token**. What the page lets you do with the token decides which compromise steps apply:

* If the token's value can be shown, follow the steps for "This is a beta tunnel."
* If the token can only be rotated, follow the steps for a **Beta token**.

The branches do differ. For instance, the step of revoking an archived tunnel's tokens is skipped on the "This is a beta tunnel" branch.